**A gateway run by another team**

A toy maker's outbound gateway is operated by its parent company and decrypts traffic by default. The developer connecting a warehouse stock server to Claude Enterprise is not comfortable letting that gateway read every credential in the install.

An MCP tunnel in Claude Enterprise has two tokens at stake here, the setup token and the connect token. Letting a TLS-intercepting forward proxy inspect all connections is appropriate only when it is trusted with both. Otherwise, exempt the tunnel client from inspection. The connect token is then hidden, and the proxy sees just the setup component's requests and its setup token.

The toy maker should expect two costs. The parent company has to exempt two hostnames. The exempt connections also carry no Tenant Restrictions header, so Tenant Restrictions, a network-level access control, do not apply to them.